**Comparison: ongoing work in the two MCP tunnel Helm modes**

Anthropic's Helm chart for MCP tunnels (Claude Platform, research preview) runs either with programmatic access, using Workload Identity Federation, or without it (`setup.enabled: false`). The modes differ most in credential maintenance.

| | Programmatic access | Manual |
|---|---|---|
| Server certificate | Renewed by a CronJob | Re-signed by you |
| Tunnel token rotation | Atomic, handled by the chart | Console click, Secret update, restart |
| Restart for a new certificate | None | None |

**Certificates, programmatic.** The CronJob (Helm `fullname` + `-cert-renew`) runs `setup renew-cert` daily per `serverCert.cronSchedule`, default `0 0 * * *` UTC. It acts only inside the `serverCert.renewBefore` window, default 30 days before expiry. Signing uses the CA in the Secret, involves no API calls, and requires only chart-granted RBAC. You must still monitor expiry and confirm completion.

**Certificates, manual.** No CronJob exists. In the `mcp-tunnel/` directory kept from install, and with the existing CA (never a regenerated one), create a request using `openssl req -new -key data/tls.key -out /tmp/server.csr -subj "/CN=${TUNNEL_DOMAIN}"`. Sign it using `openssl x509 -req -in /tmp/server.csr -CA data/ca.crt -CAkey data/ca.key -CAcreateserial -out data/tls.crt -days 90 -extfile data/tls.ext`, then re-apply the `mcp-tunnel-cert` Secret. In both modes the proxy hot-reloads from the Secret mount.

**Tokens, manual.** **Rotate token** on the Console's tunnel detail page invalidates the old token immediately. Update the `tunnel-token` key of the `mcp-tunnel-token` Secret promptly, then run `kubectl -n mcp-tunnel rollout restart deploy/mcp-tunnel`. Before that rollout completes, a pod restarted by eviction, node drain or OOM with the old token can't reconnect. Stricter availability requirements therefore point to programmatic access.